**One plugin out of five didn't install**

On her first day, a new hire named Nadia selected five team plugins in Claude Code and installed them together. Three arrived, one was refused, and a fifth that builds on the refused one failed.

The refused plugin's entry has a `headersHelper`, a command that prints the HTTP headers for its archive download. Claude Code refuses such a plugin when it is installed along with several others at once, from a plugin suggestion, or as another plugin's dependency, and directs the user to that plugin's own view in `/plugin`. The other plugins in a bulk install still install. A plugin that depends on the refused one keeps failing until the user installs the refused plugin by itself.

Nadia opens the refused plugin's view in `/plugin`, reads and accepts the command, and then installs the dependent plugin.